Comparing the compaction lists of Claude Platform on AWS and Claude Models on Google Cloud (Anthropic managed) turns up one family that only the Google Cloud side has. Versions 5, 5.1 and 5.2 of it can have long histories summarized there in beta, whether the work goes through the Messages API or Managed Agents. On Claude Platform on AWS, no version of it is listed. The family is Claude Mythos.